**The built-in guard fails closed**

Claude Code's built-in guard is a policy mod that loads ahead of every mod a user installs, a mod being a plugin that runs code inside Claude Code. The guard fails closed in two situations. If it can't read managed settings, it refuses every user's mod at load. If a user's mod approved a tool call and the guard can't check the deny rules for that call, it refuses the call.